**Q: I unzipped a Word file and figured I could add a comment by dropping in one comments.xml file. That's all it takes, right?**

No. According to the docx skill in Anthropic's anthropics/skills GitHub repository, comments in a `.docx` require six cross-linked files, so one XML file on its own is not enough. A `.docx` is a ZIP archive of XML files, and the parts that hold comments refer to one another. For that reason the skill ships a helper script, `scripts/comment.py`, and tells Claude to use it to create them. The path is relative to the skill's directory. A basic call against a folder that holds the unpacked document looks like this:

```bash
python scripts/comment.py unpacked/ "Fees & expenses cap is too low"
```